Late on a maintenance evening, the signature check at a sports league's fixtures service comes back with a failure. The developer's instinct is to rerun the whole checklist from the top of the last step and refill every field in his notes.

His Claude Enterprise MCP tunnel is moving to a new certificate authority (CA) that the league supplied with its key. When `openssl verify -no-CApath -no-CAstore -CAfile ca.crt` doesn't print `OK` for the stored `tls.crt`, he revokes nothing. He corrects any setup error and repeats the step that issues the server certificate.

One field in the notes must stay as it is. On Helm, that step says to record the old Secret's name from `certificates.caSecret`, but on a repeat the value already names a new Secret. Writing it down again would overwrite the old name, which going back and the final cleanup both use.